Chidi moved to a different squad last week, and the automated security sweep he set up over three repositories has produced nothing since. He can't tell whether the trouble is on GitHub or with his company's Claude settings.

The sweep is a Claude Code cloud scheduled task, a saved prompt, repositories and connectors that run automatically in the cloud (research preview). Its **History** shows: "The last run was blocked because it couldn't access something it needs, or your organization's policy doesn't allow it."

The warning names two possible causes, and Chidi checks them in order:

1. He confirms that his GitHub access covers the task's repositories.
2. If it does, he asks an Owner of his Claude organization whether a policy blocks the task.

Once a later run starts, the warning clears.